**I was going to ship SVG icons for my MCP server's resources, since surely every client can draw an SVG these days. Safe assumption?**

No, SVG support isn't guaranteed. In the Model Context Protocol (MCP) 2026-07-28 schema, a `Resource` can carry an optional `icons` array of sized icons for display in a user interface. Clients that support rendering icons MUST support at least `image/png` and `image/jpeg` (and `image/jpg`). They SHOULD also support `image/svg+xml` and `image/webp`, but those two are recommendations. SVG is scalable, yet it requires security precautions.

PNG or JPEG is therefore the choice that works in any icon-rendering client:

```json
"icons": [
  {
    "src": "https://example.com/rust-file-icon.png",
    "mimeType": "image/png",
    "sizes": ["48x48"]
  }
]
```

These requirements apply only to clients that render icons at all.